**Does an agent's `sub` start with `https`, like the issuer?**

*I assumed that the subject of a Managed Agents grant was the issuer URL plus the agent ID.*

It's built from the issuer URL, but the scheme changes and a path sits in between. In a workload authorization grant signed by a self-hosted Claude Managed Agents deployment, `sub` is the deployment's issuer URL with `wimse` replacing `https`, followed by `/issuers/default/agent/` and the agent ID. With an example issuer of `https://agents.example.com`:

```
wimse://agents.example.com/issuers/default/agent/<agent ID>
```

One variation exists. If the deployment's operator gives you a tenant ID for that agent, it takes the place of `default`:

```
wimse://agents.example.com/issuers/<tenant ID>/agent/<agent ID>
```

Keycloak needs this exact value as the **User ID** when you link the agent's user to the deployment's identity provider.